**Order and roles when tool output joins a Claude conversation**

Two things enter the history once your tools have run: the reply in which Claude asked for them, and the results. The reply is added first and in full, with all of its content blocks, under the assistant role. The results are added second under the user role, even though your code produced them, as a list of `tool_result` blocks. With the Anthropic Python SDK, this takes a pair of `messages.append` calls, where `tool_results` is that list:

```python
messages.append({"role": "assistant", "content": response.content})
messages.append({"role": "user", "content": tool_results})
```